Two screens in a running-coach app on Claude Opus 5 have different needs. On the command bar, every entry must trigger some action, whether logging a run, adjusting the plan or fetching a forecast. The "Should I run outside?" button must always fetch the forecast specifically.

The Claude API's `tool_choice` parameter has a forcing value for each, and they differ in who selects the tool. For the command bar, Claude must use at least one tool and picks which:

```json
{"type": "any"}
```

For the button, the developer picks, and Claude must use the tool that is named:

```json
{"type": "tool", "name": "get_weather"}
```

Both depend on a model that supports forced tool use, such as Claude Opus 5 or Claude Fable 5. Claude Fable 5.1/5.2, Mythos 5.1/5.2, Opus 5.5/5.6 and Sonnet 5.5/5.6 answer either value with a 400.